`CreateInference` and `CreateBatchInference` are separate IAM actions on Claude Platform on AWS. The first authorizes `POST /v1/messages` and the second authorizes `POST /v1/messages/batches`. Denying one has no effect on the other, so a policy meant to prevent all model calls must deny both. This example does so for one workspace:

```json
{
  "Version": "2012-10-17",
  "Statement": [
    {
      "Effect": "Deny",
      "Action": [
        "aws-external-anthropic:CreateInference",
        "aws-external-anthropic:CreateBatchInference"
      ],
      "Resource": "arn:aws:aws-external-anthropic:us-west-2:123456789012:workspace/wrkspc_01AbCdEf23GhIj"
    }
  ]
}
```